No connection ever comes up between your tunnel client and its Claude Enterprise MCP tunnel, and you want to know which layer is broken: name resolution, the TCP connection, TLS or the local proxy. One command inside the `tunnel-client` container tests all four, and that command is `/tunnel-client doctor`. Repair the layer it flags. Should it flag nothing, two causes remain that it doesn't fail on: a tunnel at capacity, or an `exceeds limit 100` line in the log.